Blast Radius is a mod for Claude Code, kept in the folder `claude-code/mods/blast-radius` of the anthropics/claude-code-playground repository on GitHub. A mod is a plugin with a hooks module that can change what Claude Code does and draw its own UI. This one holds a risky shell command and shows what the command would change before it runs. It is shared as a small, complete example of a mod that pauses a tool call and asks the user to decide.